**Coloring part of the line above the message box**

Six colors besides gray are available for the organization text above the message box in Claude Desktop on third-party (3P): red, green, yellow, blue, magenta, and cyan. A status line program gets them by printing ANSI codes in the ranges `31` to `36` or `91` to `96`, and switches back to the default gray with `0` or `39`. Asking for any other color yields gray, and bold or similar codes change nothing in the status line.